The smallest possible custom Claude skill is a directory containing a single file. An author may add executable code under `scripts/` (for example `process.py` or `utils.js`), templates and data files under `resources/` (for example `template.xlsx`), and extra markdown documents, but the skill needs none of them. The one file that cannot be omitted carries the instructions and YAML frontmatter, and it is named `SKILL.md`.